**Q: If I let Claude edit my Word documents and Excel workbooks, I can see exactly what it changed, right?**

Right. Anthropic's Claude product overview says that in Word and Excel, changes show as tracked edits or highlighted cells so that you can review them. The overview places this under the heading "You have control and the final say" and adds two more points: Claude cites sources, and it asks before it acts if you prefer. One of its sample tasks illustrates the spreadsheet case. Asked to roll a second-half budget forward with a new headcount plan, Claude lists its Excel step as "Re-phase H2, flag every cell I touched."